**We're evaluating Outreach alongside Claude. What results does Outreach actually claim on its Claude marketplace page, and what does it credit them to?**

Outreach's plugin listing in the Claude marketplace makes three claims and ties all of them to one cause: embedding agentic AI across every revenue workflow. By doing that, the listing says, Outreach increases sales productivity, boosts pipeline, and gives leaders "the visibility and predictability they need to grow revenue at scale." These are statements in the listing about the Outreach platform, which it describes as an end-to-end AI Revenue Platform for all go-to-market teams. The listing states them without figures.